**Will Anthropic's reviewers still look at our traffic once Enterprise Frontier Safeguards is on?**

*We're on Claude Platform on AWS, and honestly I was hoping to keep their review and not staff our own.*

You'll need to staff it. Anthropic Human Review, in which a small, specialized team at Anthropic reviews prompts and responses, is always off under Enterprise Frontier Safeguards (EFS, in beta). The Claude Console turns it off for the workspace when you save the EFS setting.

After that change takes effect, the Anthropic team stops reviewing the workspace's new prompts and responses, and your own team is responsible for reviewing Safety Cases. Those are delivered to the bucket you select under **Safety Case and Transcript storage**.